**If I hide Claude's thinking with `display: "omitted"`, how does the API remember the reasoning on my next request? There's no text to send back.**

The reasoning travels in the thinking block's `signature` field. That field holds the full thinking, encrypted, and it is identical for every `display` value, so choosing `"omitted"` over `"summarized"` doesn't change it. When you return the block, the Claude API uses the signature for two jobs: confirming that Claude wrote the block, and restoring the reasoning for the new request.

Treat the value as opaque. Don't try to parse it, and don't write code that relies on how long it is, such as a fixed-width database column or a length check. Store it exactly as received.